**Do I need separate scan-checking logic for initial setup and for the per-build runs?**

One routine covers both. In a Claude Enterprise Plugins API release pipeline, the content scan check is identical in either place. Read the version:

```http
GET /v1/organizations/plugins/{plugin_id}/versions/{version}
```

If `content_scan` is `null`, the version was not scanned and there is nothing to wait for. Otherwise, read the version again every 30 seconds until `content_scan.status` is something other than `processing`. Most scans complete in about 1–2 minutes. The API sets no time limit of its own, so give the routine a cutoff, such as 15 minutes, and stop polling when you reach it. The scan runs in the background, so the upload call never waits for it.